**Removing a Skill and every version in one PHP call**

A Skill that still had versions could not be deleted through the beta Skills service before 2026-08-31, because the request was refused. Code that counted on that refusal should be reviewed, since Anthropic PHP SDK 0.45.0 made the deletion remove the Skill and all of its versions together. The result is now an `Anthropic\Beta\Skills\BetaDeletedSkill`, which replaced `SkillDeleteResponse`. The method in question is the beta `delete()`:

```php
$client->beta->skills->delete($skillID); // removes all versions too
```